**Q: Every mcpdo events command gives `events_unsupported`. Cause?**

There are two possible causes: the connection is legacy, or the server doesn't advertise the MCP Events extension (`io.modelcontextprotocol/events`). That extension is defined only for the 2026-07-28 protocol and later. In either case, `mcpdo`, the experimental connection client in the `@modelcontextprotocol/inspector` package, fails every `events/*` command with `events_unsupported` and sends nothing to the server.

Connect in the modern protocol era, either by setting `protocolEra: "modern"` on the catalog entry or by passing the flag:

```bash
mcpdo connect my-server --era modern
mcpdo @my-server events/list
```

If the connection is modern and the error persists, the server isn't advertising the extension.